**The shortest client setup inside a pod**

A new hire on a pottery studio's class-scheduling assistant asks how much sign-in code the Python service needs now that it runs on EKS without a stored key. She expected a dozen lines of configuration.

One line is enough. The service uses Workload Identity Federation (WIF), in which the Anthropic SDK exchanges the pod's projected token for Claude API access. The SDK reads the federation settings from the environment automatically, provided the Pod spec sets these five variables:

- `ANTHROPIC_IDENTITY_TOKEN_FILE`
- `ANTHROPIC_FEDERATION_RULE_ID`
- `ANTHROPIC_ORGANIZATION_ID`
- `ANTHROPIC_SERVICE_ACCOUNT_ID`
- `ANTHROPIC_WORKSPACE_ID`

With them in place, the client takes no arguments:

```python
import anthropic

client = anthropic.Anthropic()
```

The first variable holds the token's path, such as `/var/run/secrets/anthropic.com/token`. The other four hold the IDs of the federation rule, organization, Anthropic service account and workspace.